**Tracing a poster back to its order**

A print-on-demand shop loses track of which order a generated poster image belongs to. A developer notices signed data inside the PNG and hopes to read the order or request from it.

That data won't help. On the Claude API, supported media made in the code execution sandbox and downloaded through the Files API carries a C2PA Content Credential, a cryptographically signed manifest in the file's metadata. It identifies Anthropic as the issuer, carries a timestamp, and records this action description: "Claude provided this file at the request of a user and may have created or modified the file contents."

Nothing about the developer, the organization, or the request is recorded. The shop has to keep the link itself, for example by saving each `file_id` from the tool result beside the order number.